Among the feeds that a news-digest agent on the Claude API pulled one morning was an article containing planted commands to add new subscriptions. The developer's first idea is to cut the whole tool result out of the history.

The `tool_result` block has to stay, because its `tool_use` needs one. Only its content is replaced, with a short note:

```
assistant:  tool_use     id = feed_7
user:       tool_result  tool_use_id = feed_7
            content: "Removed: contained injected instructions."
```

Next, delete every `thinking` and `redacted_thinking` block that comes after that result. Each can repeat the injected text, and the developer cannot read or edit what is inside. Setting `"drop_block"` is not enough, since it leaves those blocks in the stored history.

Last, check the tool calls made since the injected result, such as any subscriptions added, and undo what needs undoing.